**How to choose a first AI agent project at a financial institution**

These steps follow the advice in Anthropic's October 30, 2025 article "Building AI agents for financial services."

1. **Pick a problem people already agree on.** The article says the best agent initiatives start with things everyone already accepts need fixing.

2. **Define clear metrics.** Metrics show whether the solution actually works, and they help build momentum for wider adoption.

3. **Favor high impact and low risk.** Look for processes that already have human oversight, or where imperfect automation would have minimal consequences. Natural entry points named in the article are customer service triage, internal knowledge retrieval, and routine data validation. In each, an agent can reduce workloads while humans stay in the verification loop.

4. **Give the agent a single straightforward task.** Suggested examples are flagging unusual transaction patterns, monitoring compliance deadlines, and automating document classification.

5. **Identify the actions that need a person's sign-off.** Human-in-the-loop authorization means that a person approves an action. The article advises working out which actions require it, whether for risk or for regulatory reasons. Where an action is high-risk, consider how the system, agentic or otherwise, can fail in a known safe state.

6. **Use the deployment to learn.** According to the article, each low-risk implementation builds a practical understanding of what agents can do, the patterns in their limitations, and what integration requires. Technical staff learn to fine-tune prompts and monitoring systems where mistakes are learning opportunities rather than costly errors, and they carry that experience into higher-risk use cases later.